Opting in an AWS account that serves Claude Fable has to wait for an answer when you are preparing to offer zero data retention (ZDR) to your customers ("end customers") through Amazon Bedrock. Two other questions need settling at the start: is your company able to offer ZDR, and do previously accepted terms extend to it? All three matters go to your Anthropic account team, which you should tell up front about the AWS accounts in your plan, flagging those that serve Claude Fable.